Deleting a scheduled task removes the sessions its runs started, and deleting a chat removes the cloud sessions Claude started from it, even when the organization's custom conversation retention period is what removes the chat. These events matter for Claude Enterprise exports because no default retention period exists for these records, the remote session transcripts (Cowork in the cloud, for example) served by the Compliance API.